Ingrid has built a server that exposes warehouse stock levels to AI applications, and she has added code to announce when one item's data changes. She needs a way to tell connecting clients that this is available. In the Model Context Protocol (MCP), a server that supports update notifications for individual resources (read-only data identified by URI) declares this in its `resources` capability:

```json
"subscribe": true
```

The declaration signals that clients can watch specific resources. A client does so by sending a `subscriptions/listen` request with the resource URIs in the `resourceSubscriptions` filter. Ingrid's server then delivers `notifications/resources/updated` on the resulting stream whenever a watched resource changes. A client developer can look for the same flag to learn whether a server supports these per-resource updates.